The Supersql plugin in the Claude marketplace comes with skills, and its listing names six topics that they cover. These are connecting to a database, running a database health check, indexes, schema design, slow queries, and moving to Postgres. The plugin is described as a SQL and database client for Postgres and SQLite files on a Mac.